**Checklist: what to settle before your service creates Managed Agents sessions**

Some choices about a Claude Managed Agents session (a running agent instance inside an environment) can be revised later and some cannot. Go through these items before shipping the code path that creates sessions.

☐ **Vault IDs are known up front.** `vault_ids` can be given only at creation. The API rejects an update request that sets it.

☐ **The spend cap is decided.** A session's `budget` is the cap set at creation, and an update can only change or remove it. The amount is in cents, so `"500"` is $5.

☐ **Adjustable fields are not over-planned.** `title`, `metadata`, `agent.tools` and `agent.mcp_servers` can be overridden by updating the session. The two `agent` fields are session-local.

☐ **The labeling scheme fits.** `metadata` accepts user-provided key-value pairs with at most 8 keys, so choose which identifiers earn a slot.

☐ **The workspace ID is in config.** The service should print the live trace link immediately after creation, so that a user can watch tool calls and messages in the Anthropic Console in real time:

```
https://platform.claude.com/workspaces/{workspace}/agents/sessions/{session_id}
```

`{workspace}` is the API key's workspace, and `default` is right only for the organization's Default workspace. For any other workspace, take the ID from the Console URL bar and keep it beside the API key, because the session response omits it and the Console offers no workspace-agnostic session route.

☐ **The end of life is agreed.** Archiving leaves a read-only session and is irreversible. Deleting permanently removes the session together with its event history, container and checkpoints.